**Question:** Our chatbot depends on the longer 1-hour prompt cache. Did Claude in Microsoft Foundry have that from the start, or only the short one?

**Answer:** It had both. When Claude in Microsoft Foundry launched for Azure customers on November 18, 2025, prompt caching was accessible in its 5-minute form and its 1-hour form. Caching was one of several Messages API capabilities included on that day. The others were extended thinking, PDF support, the Files API, Agent Skills, and tool use. A chatbot that combined 1-hour caching with tool calls and uploaded files therefore had all three of those pieces available on Foundry from launch.